**I'm browsing the research agent demo and see a skill called executive-briefing. What does it do, and when does it kick in?**

The executive-briefing skill lives at `research-agent/.claude/skills/executive-briefing/SKILL.md` in Anthropic's GitHub repository anthropics/claude-agent-sdk-demos. Its job is to transform research findings into executive-ready briefings. The front matter of the file states both the purpose and the activation words:

```
---
name: executive-briefing
description: "Transforms research findings into executive-ready briefings. Automatically activated when user mentions 'executive', 'briefing', 'C-suite', 'board', 'leadership', or 'presentation'."
---
```

According to that description, a user who mentions any of those six words activates the skill automatically.